Picture a chat application on Claude Platform where the first model declines a user's message and the application resends it to a second model. The user then types a follow-up. In the pattern that Anthropic demonstrates, the follow-up also goes to the second model, because the conversation continues there once the retry has happened. Keeping the conversation in place this way is the last step of the example "Retrying a refused request on another model."